**`resources/list_changed` vs `resources/updated` in MCP: same thing?**

No. In the Model Context Protocol (MCP) 2026-07-28 specification they answer different questions and have separate opt-ins on `subscriptions/listen`.

- `notifications/resources/list_changed` is about the collection. The list of resources the client can read from has changed. A client requests it with the `resourcesListChanged` filter field.
- `notifications/resources/updated` is about a particular resource. That resource has changed and may need to be read again. A client opts in for chosen resources with the `resourceSubscriptions` field.

Both go from server to client. Use `resourcesListChanged` to keep a menu of available resources current, and `resourceSubscriptions` to learn when something like `file:///project/src/main.rs` should be re-read.